**Where to look: reading the latency report you were handed**

You approved a budget, a measured latency search compared many changes to your Claude API workload on an eval, and the report has arrived. It follows the standard latency report and adds two sections. Each question below has a place in it.

| Your question | Where the answer is |
|---|---|
| How did a particular mix of model, effort and thinking do? | Each such mix is a configuration, and the results include a plot or table that covers all of them. |
| Was a given lever (candidate change) looked at? | The options table serves as the account of what was tried. |
| How was that lever measured? | Its Note cell in the options table names the route that measured it. |
| What do I lose by taking a trade? | The Note cell states what the trade gives up. |
| Which rules decided the outcome? | They are in the added section "the rules written beforehand". |
| How much of my budget went? | That same section gives the approved budget and the spending. |
| Why did something vanish after the first pass? | The added section "combinations by configurations" lists what the first pass dropped and on what number. |
| What never ran in the combinations? | "Combinations by configurations" also lists what was left out. |

A combination here is a set of changes switched on together, and a pass is one interleaved run of configurations over the same tasks, with your current setup included as the baseline. Before accepting a faster result, read the Note beside each change that it keeps.